**The beta is in my config file. Isn't that enough to trust a zero drop count?**

*Our Claude client lists `thinking-binding-controls-2026-08-01` at startup, and the dashboard shows no dropped thinking. Done?*

Listing it is not the same as delivering it. A response includes `input_transformations`, the field that reports dropped thinking blocks, only when that beta reaches the platform. Without it, blocks are dropped silently, and your zero says nothing about whether the history is clean.

A name can go missing in transit. Amazon Bedrock's InvokeModel API reads betas from the body's `anthropic_beta` array, not from a header. Google Cloud reads one `anthropic-beta` header and ignores the rest. Not every platform accepts every beta, either. Confirm that the name arrives in the form your platform reads before you interpret the count.